**Which IDs a memory version redaction needs on Amazon Bedrock**

Redacting a memory version (one recorded change to a memory) through the beta Claude API on Amazon Bedrock takes two IDs, both placed in the URL path. An ID beginning with `memstore_`, such as `memstore_01Wf3kQ8tZxB2mVr7HcJ4aNd`, names the store that contains the version and fills the `memory_store_id` parameter. An ID beginning with `memver_`, such as `memver_011CZkZBJq5dWxk9fVLNcPht`, names the version itself and fills `memory_version_id`.

```
/anthropic/v1/memory_stores/memstore_01Wf3kQ8tZxB2mVr7HcJ4aNd/memory_versions/memver_011CZkZBJq5dWxk9fVLNcPht/redact
```

These are the string path parameters of the Redact a Memory Version endpoint, which is called with POST.